# How to prepare a Claude Code plugin for its first release

Six steps come before a Claude Code plugin's first release: choose a permanent name, decide how to version, validate, install from a local marketplace, fill in the metadata users see, and run the eval suite if one exists. A marketplace is the JSON catalog that users install plugins from. This walkthrough follows the six in order.

1. **Name it.** Use kebab-case, as in `deploy-helper`; `claude plugin validate` warns about other forms. Users install, enable, and configure a plugin as `name@marketplace`, so consider the name fixed. For a friendlier label, set `displayName` in `plugin.json`, the plugin's manifest.
2. **Settle on versioning** before anyone installs a copy.
3. **Validate** the plugin from your shell.
4. **Rehearse the install.** Create a local marketplace that lists the plugin and register it:

   ```bash
   claude plugin marketplace add ./path-to-marketplace
   ```

   Install the plugin from that marketplace, then start a session and confirm that it loads.
5. **Describe it.** In `plugin.json`, set `description`, `author`, `homepage`, and `repository`. The `homepage` value has to parse as a URL. Put a `README.md` at the plugin root as well.
6. **Run the evals**, if the plugin has an eval suite. This command catches regressions when you change the plugin:

   ```bash
   claude plugin eval
   ```

Later releases need a shorter pass. Each time, check the version, validate the plugin, and confirm that the new version loads.